A team running a real-estate listing assistant has hand-marked four spots in its prompt for reuse: the instructions, a style guide, a neighborhood briefing and a set of sample listings. They then add one request-level setting so that the growing chat is cached too, and every call starts returning a 400.

On the Claude API, a request has 4 cache breakpoint slots, each marking the end of a cached prefix. Automatic caching, the top-level `cache_control` field, can be combined with explicit `cache_control` markers on content blocks, but its breakpoint consumes one of those slots. When explicit markers already hold all 4, the request is rejected with a 400.

The fix is to remove one explicit marker, leaving three plus the automatic one. Caching is a prefix match, so if the instructions and style guide change together, one marker at the end of the style guide covers both.